**Fourteen tools for scholarly research in Claude**

Fourteen tools make up one Claude connector for scholarly research. Five have "work" or "works" in their names: `analyze_works`, `find_candidate_works`, `get_work`, `group_works` and `search_works`. Two name entities (`get_entity`, `search_entities`) and two name curations (`list_my_curations`, `submit_curations`). The other five are `claim_author_profile`, `get_my_account`, `list_citations`, `read_docs` and `resolve_references`. Together they form the tool set shown in the marketplace listing of the OpenAlex connector.